**The lookup rule for new results after an omitted response**

The rule for omitted responses in Claude API async tools (slow calls answered with `status: "running"` and completed by a later `tool_result`) begins with a lookup. Once a Claude response has been left out of `messages`, the application checks what the final `user` message holds for the call that has news. If it holds nothing for that call, the new result is added, whether running or final. If it holds a block for that call, the block is either replaced or kept as it is, since one message carries a single result per call.